**Approving a custom tool call before it runs in Managed Agents**

Some custom tool calls in Claude Managed Agents wait on an approval, and the order of steps matters. The Python client obtains a decision, then sends `{"type": "user.tool_confirmation", "tool_use_id": event.id, "result": "allow"}` (or `"deny"`) with `client.beta.sessions.events.send`. After an approval, it executes the tool and follows with a `user.custom_tool_result`; after a refusal, it does neither. The sequence is triggered by an `agent.custom_tool_use` event whose `evaluated_permission` is `"ask"`.